**Our dashboard is internal, just for staff. It's fine to call Claude straight from the front-end JavaScript, right?**

No. Make Claude API calls from your own back end, and that advice covers internal tools too. Code that runs in a browser is exposed to whoever loads it: anyone able to open your webpage can copy the credential out of the page's code. From then on, that person can use it for anything the credential permits, well beyond what your dashboard was built to do.

Keep the API key on a server and make the request there. The Anthropic TypeScript SDK (`@anthropic-ai/sdk`) supports server runtimes such as Node.js 20 LTS or later (non-EOL versions), and it disables web browser use by default to avoid exposing API credentials.